A `tool_use` block is the part of a Claude API response that describes a call to a client tool, which the developer's application runs. It holds the call's `id`, the tool's `name`, and the arguments in `input`. With the Python SDK, where `response` is the return value of `client.messages.create`, this code finds the first such block and prints the call:

```python
tool_use = next(block for block in response.content if block.type == "tool_use")
print(f"Claude called {tool_use.name} with {json.dumps(tool_use.input)}")
```